A Claude API request gets rejected if it puts `strict: true` on the computer use or browser use toolset entry. The flag turns on strict tool use, which holds tool inputs to a JSON Schema, but these two entries don't take it. Leave it off the computer use entry, `computer_toolset_20260801`, and off the browser use entry, `browser_toolset_20260801`.